The usage numbers for a tax-question chatbot on Claude Opus 5.5 look wrong to its developer. The reasoning fields in the stored responses are blank, yet each follow-up request carries more input tokens than the visible text can explain.

Blank text doesn't mean zero tokens. On the Claude API, a thinking block that the model keeps counts at the length of the full thinking, even when the block's `thinking` text is empty. Claude Opus 5.5 keeps blocks from all earlier turns by default.

One measured case shows the effect. A first request on Claude Opus 5.5 had 64 input tokens and 505 output tokens, of which 163 were hidden thinking. The follow-up request came to 583 input tokens. Rather than estimating from visible characters, the developer can use token counting to measure a conversation before sending it.